**Replaying an archived session, I see `"ask"` on a tool call and no policy named anywhere. Could `auto` have produced it?**

Read it as `always_ask`. Claude Managed Agents names the policy in the `evaluation` object, and tool-use events recorded before that field existed don't carry it. For those older events, derive the policy from the top-level `evaluated_permission`:

| Top-level value | Policy to infer |
|---|---|
| `"allow"` | `always_allow` |
| `"ask"` | `always_ask` |

Apply this mapping only to events that predate the field. Separately, `evaluation` is also absent when the agent names a tool that isn't enabled in the session. That event shows `"deny"`, and no policy was evaluated for it at all.